How can you tell whether the reasoning you resent to Claude was dropped? A successful response alone doesn't settle it: under preserved thinking, the feature that determines which earlier thinking blocks a model such as Claude Opus 5.5 can use, a block the model can't read after a model switch is dropped without an error. The Claude API response carries a list of the thinking blocks it dropped or let through, and that list is `input_transformations`.